Luca is assembling a request to see the past edits to his travel-booking agent's notes. His company runs Claude through AWS and gave him a workspace ID, but the URL he has been given shows no slot for it.

The workspace doesn't go in the URL. On Claude Platform on AWS, a request to the beta List Memory Versions endpoint, which lists the recorded versions in a memory store, names its workspace in a header:

```bash
-H "anthropic-workspace-id: $ANTHROPIC_AWS_WORKSPACE_ID"
```

Luca stores the ID in the environment variable `ANTHROPIC_AWS_WORKSPACE_ID` and adds that line to his curl call to `https://aws-external-anthropic.$AWS_REGION.api.aws/v1/memory_stores/$MEMORY_STORE_ID/memory_versions`. It sits alongside the SigV4 signing options and the `anthropic-version` and `anthropic-beta` headers. Google Cloud (Anthropic managed) handles this differently and puts the workspace ID in the URL path.